Energy, the tone dimension in the Brand Voice plugin that measures enthusiasm, urgency or dynamism, has four levels. High (active verbs, short sentences) fits product launches, cold outreach hooks and social media. Medium (steady pace) fits discovery content, follow-ups and case studies. Warm (empathetic, supportive) is meant for customer success, objection handling and bad news. Low (measured, deliberate) is reserved for legal language, policy docs and sensitive topics.